Filling a Claude project to its context window limit once meant that further uploads were impossible, since knowledge capacity was tied to that window. On paid plans (Pro, Max, Ultra, Team, and Enterprise), reaching the threshold no longer blocks new content: files can still be added, capacity expands by as much as 10x, and the project remains fully functional. The change comes from retrieval augmented generation, known in Claude as RAG for projects.